What arrives in a Zoom RTMS callback depends on the event. PCM 16-bit samples come in `buffer` on `audio`; H.264 NAL units, ready to decode with FFmpeg, save or stream, come in `buffer` on `video`; and a JPG/PNG image or H.264 frame comes in `buffer` on `sharescreen`. Transcribed speech on `transcript` is passed as `text` instead. All four also supply `userName` and `timestamp`. The Zoom plugin for Claude registers each of these handlers with `RTMSManager.on`:

```javascript
RTMSManager.on('audio', ({ buffer, userName, timestamp }) => {
  transcriptionService.process(buffer);
});

RTMSManager.on('transcript', ({ text, userName, timestamp }) => {
  saveTranscript(userName, text);
});
```